**From a logged-in user to a grant for the MCP server**

Employees can already sign in to Mei's coding agent with their corporate accounts. Her next problem is turning that login into something a Model Context Protocol (MCP) server's gatekeeper will honor, without prompting the employee again.

Under the MCP Enterprise-Managed Authorization extension, her client asks the enterprise identity provider (IdP) for an ID-JAG, short for Identity Assertion JWT Authorization Grant. The request is a Token Exchange (RFC 8693) sent to the IdP's token endpoint, using the Identity Assertion saved at login. Two parameters state what is wanted and for whom:

- `requested_token_type`: `urn:ietf:params:oauth:token-type:id-jag`
- `audience`: the issuer identifier of the MCP Authorization Server

Mei should note that `audience` names the authorization server. The MCP Server's own resource identifier belongs in a separate, optional parameter called `resource`. The IdP evaluates its access policy before it responds with the ID-JAG.